The `commands/` directory is treated as a legacy format by `/plugin-dev:create-plugin`, the guided workflow command in the plugin-dev plugin for Claude Code. Its guidance reads: "Prefer `skills/<name>/SKILL.md` for new plugins. Use `commands/` only when maintaining an existing plugin that already uses this layout." When Claude does write a legacy command file, the file should have a clear description and argument-hint, only the minimal necessary allowed-tools, instructions written for Claude rather than to the user, and usage examples and tips.